**Q: I turned on citations in the Claude API and expected one string with footnotes in it. What does the response actually look like?**

You get structured data. The answer is divided into several text blocks in `response.content`, and a block backed by a source has a `citations` list, which can hold more than one entry. In the Claude Cookbook's support bot example, the answer came as three blocks, and the middle one carried two citations from the same article. Shortened, a cited block looks like this:

```json
{
  "type": "text",
  "text": "You'll receive an email with your tracking number once your order ships.",
  "citations": [
    {
      "type": "char_location",
      "cited_text": "Once your order ships, you'll receive an email with a tracking number. ",
      "document_title": "Order Tracking Information"
    }
  ]
}
```

Join the blocks' text to rebuild the full answer.